**The top-level habit that fails for toolsets**

For an ordinary tool, deferral under tool search is a top-level field beside the tool's name. Carrying that habit over to the computer use or browser use toolset produces a rejected Claude API request. These toolsets, `browser_toolset_20260801` and `computer_toolset_20260801`, group several member tools under one entry, and deferral is specified member by member, resolving to one shared value across those that are enabled. The place to write `defer_loading` for them is the `configs` object within the entry.